**Questions and Answers About QuickBooks in Claude**

*What did Anthropic say was new for Intuit about this plugin?*
When the QuickBooks in Claude plugin launched on December 8, 2026, Anthropic said it marked the first time Intuit had let its customers work directly in their general ledger through an AI partner. The general ledger is a business's master record of transactions.

*How many businesses had used QuickBooks in Claude?*
Anthropic put the number at more than 85,000 on December 8, 2026, reached through organic discovery alone.

*Did those businesses come back?*
According to Anthropic's figures from the same date, 80% of them were repeat users.

*What is a reconciliation, and how many had been done?*
Reconciliation is the monthly task of matching books to bank activity. Anthropic reported on December 8, 2026 that customers of QuickBooks in Claude had completed more than 120,000 of them.

*Where do the books live when Claude works on them?*
They stay in QuickBooks, and actions taken with the plugin are recorded there.

*How can a user check where a change came from?*
Every change is linked by a traceable ID to the conversation behind it. That link lets the user see what Claude proposed and what the user approved.

*Can the connection be ended?*
Yes. The user chooses what to share with Claude and can disconnect the QuickBooks in Claude plugin at any time.